`404` is the error that the Admin API's project tag endpoints return for claude.ai projects that they don't serve. These endpoints, in beta for eligible Claude Enterprise organizations, read and set labels such as `cost_code` for cost reporting. The named cases are:

- projects protected with trusted devices
- deleted projects
- projects that belong to other organizations
- projects that claude.ai creates for a feature of its own

The list isn't exhaustive, so a project that fits none of these descriptions can also get a `404`.